An optometry chain has two older arrangements with Anthropic: a health-data agreement and a no-retention setup. Its developer is sketching where the company could run Anthropic's enterprise safeguards, with Google Cloud, AWS and the existing Claude organization as the candidates.

All three drop out. For a company with a Business Associate Agreement (BAA) with Anthropic, Enterprise Frontier Safeguards (EFS, in beta) is not currently available on Claude Models on Google Cloud (Google managed) or on Amazon Bedrock.

A company that has both a BAA and Legacy Zero Data Retention (ZDR) uses EFS in a new organization. It must not confirm that its current organization is free of protected health information (PHI), whether in the Verification Portal, Anthropic's site for applying to programs, or through its account team. On Claude Platform, EFS is open only to organizations that don't process PHI.